**Design note: a dashboard of pending spend limit increase requests (Claude API)**

*Goal.* An internal page shows open spend limit increase requests next to each requester's spending figures. Its data comes from the Claude API endpoint `GET /v1/organizations/spend_limit_increase_requests`, filtered with `status[]` set to `"pending"`.

*Why this endpoint is enough.* For a pending request, the response carries a live `spend_summary` for the requester. Because the summary is live, the dashboard calls the endpoint again on each refresh and does not reuse stored figures.

*Request headers.* The client sends `anthropic-version: 2026-10-21`, the value used in the endpoint's example call. The header takes a string and is optional here.

*Spending columns.* The data model follows the endpoint's example response, where `spend_summary` holds `amount`, `period_to_date_spend`, `currency`, `period`, `spend_limit_id`, `actor`, `scope`, `source` and `auto_raise`. That example writes `amount` as `"50000"` and `period_to_date_spend` as `"12050.5"`, both strings, so the parser reads them as strings and converts them before any comparison. The `currency` value, `"USD"` in the example, is displayed next to them.

*Person columns.* In the example, a request's `actor` is an object of `type` `"user_actor"` with `name`, `email_address`, `deleted` and a `user_id` in `user_...` form. The `resolved_by` object has the same fields there, so one parsing function handles both.

*Detail panel.* An expandable row shows the nested objects. From `auto_raise` it prints `expires_at`, `spend_limit_increase_request_id` and `reverts_to`, which the example gives as `{"amount": "50000", "type": "amount"}`. From `scope` and `source` it prints the `type`, `"user"` in the example, and the `user_id`.